**How much time does GC AI save lawyers? Where does the number come from?**

The reported figure is an average of 14 hours per week. It comes from a structured survey of more than 100 active customers of GC AI, the Claude-powered platform that in-house legal teams use to research questions, review contracts and draft documents. The number is self-reported: the surveyed in-house teams stated how much time they saved. It appears in Anthropic's customer case study on GC AI, where Co-founder and CEO Cecilia Ziniti says the platform "becomes their first stop when they encounter a legal question."